**Budget control when buying groceries through Claude**

Keeping a grocery budget under control is one of the selling points on a French-language plugin page in the Claude marketplace. The line reads: "Budget maîtrisé : profitez de vos avantages Club et cagnottez à toutes les courses." In English, it tells shoppers to enjoy their Club advantages and to accumulate loyalty credit each time they shop. The claim is made by the listing for Carrefour, a grocery shopping plugin for Claude.